In Section 6.3, the NIH-FDA clinical trial protocol template (an asset of the clinical-trial-protocol skill in Anthropic's anthropics/healthcare repository) addresses studies where some investigators stay unblinded, for instance so they can adjust medication. In that case the protocol should explain how the other investigators are shielded. The template also asks for the efforts made to keep the study intervention and control/placebo as indistinguishable as possible, any measures used to prevent unblinding by laboratory measurements, and plans to manage and report inadvertent unblinding.